**Q: The Claude model I'm trialing has a better time to first token than my current one, but users stare at an empty chat window for longer. Is my measurement broken?**

Possibly not, because these are two different waits. Time to first token (TTFT) and time to first visible output can move in opposite directions. A Claude model that thinks before producing its first output can show the user something later even though its TTFT is shorter, since the thinking comes ahead of the reply.

If what matters in your product is how soon a person sees a response begin, measure time to first visible output for each candidate model directly instead of relying on TTFT as a stand-in.